Priya keeps one Claude Code settings file for her Mac laptop and her Linux build server. Some path entries with asterisks behave as she expects on the laptop, yet on the server they seem to match nothing.

The cause is a platform difference in Claude Code's sandbox. The `sandbox.filesystem` lists (`allowWrite`, `denyWrite`, `denyRead`, `allowRead` and `ask`) control which paths sandboxed commands can read and write. On macOS the wildcards `*`, `?` and `**` work in these lists. On Linux and WSL2 they work in fewer places: the write lists accept only a trailing `/**`, and the read lists accept other wildcards only after the first directory name of the entry's full path. Priya should review each wildcard entry against those Linux rules and, where one doesn't qualify, list directories or individual paths instead.